A developer building a website bug-triage agent expects Claude to read console messages and network activity, but Claude only clicks, reads pages, and takes screenshots. His request declares the browser use tool on the Claude API with this `tools` entry:

```json
{ "type": "browser_toolset_20260801" }
```

That entry declares 31 member tools, the individual actions Claude can call, and 27 are available by default. Four optional members are disabled and appear only once enabled: `javascript_exec`, `file_upload`, `read_console`, and `read_network`. The triage agent is missing the last two, so those are the ones to enable.

Switching on all four for convenience is not advised. For security, `javascript_exec` and `file_upload` should stay disabled unless the task needs them, since Claude acts on open-web content that can be written to manipulate it.